**Surely a webhook about a broken key doesn't depend on that key. Or can a key failure silence its own alert?**

In one case it can. With organization webhooks (beta on the Claude API), two conditions have to hold together: the encryption key of your organization's default workspace fails, and that key encrypts your endpoint's name, description, or signing secret. The endpoint might then miss every event until the key works again. That includes the `external_key.failed` event for that very key, and it covers other event types the endpoint subscribes to as well.

Cover the gap with signals that don't travel through the endpoint. Alert on the Messages API errors `cmek_key_disabled`, `cmek_key_network_blocked`, and `cmek_key_unreachable`, and catch up on missed events at a regular interval.